**Claude for Financial Advisors: what the plugin is and who does what**

Claude for Financial Advisors is a plugin listed on the Claude marketplace. It gives financial advisors ready-to-run workflows in Claude Cowork. The workflows draw live data from the tools that the advisor's firm already uses, and they reach those tools through third-party connectors.

Two design points govern data handling. First, the plugin itself holds no client data. Second, any write back to an external system is approved by the advisor.

The listing also divides the work between Claude and the professional. Claude gathers, organizes, summarizes, compares and presents information. The advisor exercises judgment, makes the recommendation and gives the advice. Under this arrangement, a summary or comparison from Claude is material for the advisor to weigh, and the recommendation to the client remains the advisor's. The plugin is for financial professional use only and is not investment, legal, or tax advice.

Because the workflows depend on live data from a firm's own tools, the plugin includes a setup skill named onboarding. It welcomes a new user of Claude for Financial Advisors and sets that user up. During onboarding, the skill gets to know the advisor's firm, learns the advisor's day-to-day pain points and tech stack, and walks the advisor through connecting their tools.